A project that contains an `sfdx-project.json` file counts as a Salesforce project for the Salesforce Development plugin, and its presence activates an agent automatically. Requests go to skills first and to the SF CLI next, with direct API calls held back as the last resort. The agent that applies this routing is `salesforce-dev`, the plugin's primary Salesforce development agent.